**Mixed fleet of Claude models: which ones need re-testing after the sampling cleanup?** We're deleting `temperature`, `top_p` and `top_k` for API version `2026-10-21` and can't re-evaluate everything.

Sort your calls by model. Claude 4.7 and later models already accept only the default sampling values, so deleting the parameters changes nothing and they sample as before. Put your testing time into models that accept other values, such as Claude Sonnet 4.6. If a Sonnet 4.6 request lowered `temperature` to get more consistent output, it loses that effect once the parameter is gone, because it now samples at the default `temperature` of 1.0. No other setting restores it. A request that depends on the lowered value can stay on API version `2023-06-01` instead.